**Thinking blocks fail the prefix check though nothing visible changed**

Picture an agent that tells Claude its remaining token budget each turn, using a template that fills in the current number wherever that note appears in `messages`. Old notes no longer render, yet on models with preserved thinking all thinking blocks after a refreshed note fail the prefix check, and the Claude API can return 400.

The notes are cleared turn-scoped system messages (`clear_at: "next_user_message"`, beta header `mid-conversation-system-clear-at-2026-08-21`), and they have to be resent verbatim. The new number belongs in a newly appended note. Deleting an old note or changing when it clears does the same damage as rebuilding it.